**What concepts trip up newcomers to the Claude Agent SDK most, according to the workshop?**

The anthropics/agent-sdk-workshop materials for the Python SDK single out two distinctions.

One is main agent versus sub-agent. These are compared on who defines each, who invokes it, and whose context window it uses. That table appears at Stage 2 of the guide.

The other is tool versus hook, compared on who triggers it, whether the model is aware of it, and what it's for. That table comes at Stage 3.

Both comparison tables show up in the guide, the FAQ and the cheat sheet, and the repetition is intentional.